**I look after Claude Code for our engineering team, and I'd like everyone's file edits kept inside their projects. Which version do we need, and can I roll this out as an organization?**

You need Claude Code 2.1.314 or later. The setting to use is `permissions.blockWritesOutsideWorkingDirectories`, and an organization can deploy it in managed settings.

With the setting in place, Claude Code's Write, Edit, and NotebookEdit tools refuse paths outside the working directories, in every permission mode. Check that your team's installations are on 2.1.314 or a later version, since the setting requires it. Keep its scope in mind when planning the rollout: shell commands, MCP tools, and hooks aren't covered, and Anthropic's changelog says to use sandboxing to limit where shell commands write.